"Should I still deliver these answers?" asks a Go developer whose greenhouse-control service was looking up sensor readings when the agent's turn ended with an error. The service uses Claude Managed Agents (beta, header `managed-agents-2026-04-01`) with async tools, in which the agent's scripts make calls, some to custom tools that the service answers.

Two errors make the answers pointless. One is a `session.error` event that ends the turn because of a safety check by Anthropic. The other is an `exhausted` error (a `session.error` whose `RetryStatus`, in Go, has the type `exhausted`) that occurs because the thread isn't allowed to run or to use its model. Neither is a stop: the server ends the thread's scripts and closes their calls.

A closed custom tool call gets a `user.custom_tool_result` with `IsError` set to `true`. A late answer doesn't affect it. In a self-hosted sandbox, a worker can still run a closed call.